`design_project_member_added` (`DesignProjectMemberAdded`) is a Claude Compliance API activity, returned by `GET /v1/compliance/activities`, recording that a member was granted access to a Claude Design project. `design_project_id` names the project, `principal_id` identifies the member, and `principal_type` says what kind of member it is. The `role` field holds the granted role: "viewer", "commenter", or "editor". One limit applies by member kind: members of type "compartment", meaning a named access group, are always view-only.